Half the sentences in a Portuguese flashcard app's test set are trivial and half are full of idioms, so every Claude prompt's scores scatter widely. The developer compared each prompt's score range, saw the ranges overlap, and nearly discarded a rewrite that nudged most cards upward.

Those ranges correspond to `SplitScore` confidence intervals in Claude Platform's hillclimb eval report, and they are unpaired: the gap between easy and hard cards widens both. The v2 state schema also offers `PairedDelta`, which subtracts the reference's mean from the variant's mean on each shared case before computing an interval. Between-case variance cancels, which makes this comparison more powerful. Two unpaired intervals can overlap while the paired delta is clearly non-zero. The place to look is the variant's `paired` entry, keyed by split and metric id, where `significant` is true when the interval excludes zero.